`media_type` is a field of the base64 source in a Claude API image block. It sits next to `data`, the encoded image bytes, and names the format, which is `"image/png"` for a PNG file. The URL source pattern does not include it and holds just `type: "url"` and `url`. The TypeScript SDK sources compare as follows:

```typescript
source: { type: "base64", media_type: "image/png", data: imageData }

source: { type: "url", url: "https://example.com/image.png" }
```